Ravi, a freelance developer, has four small jobs to build into a client's Claude Code plugin: add one record, look something up before adding it, update a whole list, and cope when the service is unreachable. He wants a known structure for each.

The plugin-dev toolkit's mcp-integration skill has a tool-usage reference that describes four patterns for calling MCP (Model Context Protocol) tools from plugin commands and agents. Each is written as numbered steps.

The simple tool call pattern is one call with validation, and it fits adding one record. Sequential tools chains several calls, such as searching first and creating only if nothing is found. Batch operations makes multiple calls to the same tool, tracks success or failure and reports a summary, which fits the list update. Error handling retries a failed call for a maximum of 3 attempts, then informs the user and suggests checking the configuration.